The test step of the Agent Skills lifecycle requires two kinds of evaluation before a Skill for Claude is approved for production. Isolation evaluation runs the Skill alone, and coexistence testing runs it alongside existing Skills. The step verifies triggering accuracy (activation on the right queries), output quality (correct, useful results), and the absence of regressions across the organization's active Skill set.